A Go service that writes shift-handover notes for a bakery chain refers to Claude models through the named constants in Anthropic's Go SDK instead of raw strings. Asked to adopt Claude Sonnet 5.6, the developer searches the installed SDK, finds no constant for the model, and starts drafting a private one in a helper file.

The helper file isn't needed. Updating to the latest version of the SDK provides the constant for Claude Sonnet 5.6, and the same advice holds for an SDK in another language that lacks it. On the Claude API, the model's ID is `claude-sonnet-5-6`, a fixed ID with no date suffix or separate alias.

While upgrading dependencies, the developer also checks any framework or gateway that adapts requests by model ID, because a release that doesn't recognize the new ID might send settings that Claude Sonnet 5.6 rejects.